**Q: Vertex AI has thinking block-binding controls in beta, so I assumed Claude Models on Google Cloud (Anthropic managed) does too. And can I count on OpenTelemetry API spans there?**

The Vertex AI status doesn't transfer, since that's Google's platform and this one is operated by Anthropic. Thinking block-binding controls (`thinking.block_binding` plus `input_transformations`) are unconfirmed on Claude Models on Google Cloud (Anthropic managed): not verified as working or as failing. Check whether the feature's documentation page names this platform, and if it doesn't, test before relying on the controls.

OpenTelemetry tracing of API spans (destinations) is conditional. Count on it only if the API tracing documentation page names Claude Models on Google Cloud (Anthropic managed). First-party support alone doesn't settle either feature, because both are exceptions on this platform.